**Identifying the parent channel behind a Claude Tag setting**

When a parent channel is the settings level behind a Claude Tag Slack channel's `environment_id`, `guest_policy` or `instructions`, the Anthropic Terraform provider (public beta) identifies that parent by a value starting with `slch_`. The value sits in a lone read-only string named `slack_channel_id`, which at this level refers to the parent channel. In the `anthropic_beta_claude_tag_slack_channel` data source, the level is called `slack_parent_channel`, and it appears at these schema paths:

```
sources.environment_id.slack_parent_channel
sources.guest_policy.slack_parent_channel
sources.instructions.slack_parent_channel
```